**Two checkpoints compared: the predicate check and the loud gate**

Counter mode of the takedown skill in Anthropic's ip-legal plugin (claude-for-legal repository) drafts DMCA §512(g)(3) counter-notices, and it stops the user twice. The predicate check confirms the preconditions before drafting. The loud gate is a boxed warning that runs after drafting and before delivery. Both have four items on matching topics.

| Topic | Predicate check (before drafting) | Loud gate (before delivery) |
|---|---|---|
| Cause of removal | A §512 notice, not a terms-of-service action by the host | A §512 notice, not a TOS action |
| Belief | Good-faith belief of removal by mistake or misidentification | Good-faith belief that the removal was a mistake or misidentification |
| Litigation | Prepared to consent to federal court jurisdiction in the original sender's district, or to designate one if outside the US | Prepared to be sued in federal court in the claimant's district, with budget, counsel and risk tolerance set |
| Attorney | Decision made deliberately, not in reaction and not without attorney input | An attorney has reviewed the notice before it is sent |

The gate adds something that the predicate check lacks, which is a named approver. The name comes from the practice profile, the plugin's configuration file for the user's practice, under Enforcement posture → Approval matrix. The skill notes that counter-notices generally route above the ordinary DMCA takedown approver because of the federal-jurisdiction admission.

The gate also controls the final document. The skill's instruction to Claude reads: "Do not write the final output without explicit engagement."